**Escape does not discard changes in Claude Code's settings menu**

Leaving the Claude Code settings panel with Escape keeps everything you changed. Each setting is applied as soon as it is altered, so Escape acts as a close key rather than a way to decline. Altering a setting, or opening its submenu, is done with Enter or Space on the selected item. In the `Settings` keybinding context, the Enter and Space keys run `select:accept`, borrowed from the `Select` context, while Escape runs `confirm:no`, borrowed from the `Confirmation` context.